On a Friday afternoon, a construction firm writes to the makers of its site-report app: reports no longer generate. The logs show a server error an hour earlier, just after the firm's admin accepted a changed set of permissions.

The app charges the firm through Linked billing, a beta on the Claude API that connects a customer's Claude organization to one of your user profiles. A 5xx response during a code exchange for a change of scopes can leave the earlier connection ended, and customer-billed requests stay refused until an exchange succeeds. Recovery follows a fixed order:

1. Send the firm to approve again, asking for the new scopes. The approver needs the Admin or Billing role.
2. Should that exchange return `invalid_grant`, unlink the firm and have it link again.

A successful scope change yields a new connection ID and OAuth tokens, so store them.